Code debt is the first of six technical debt categories in the tech-debt skill of Anthropic's Engineering plugin (GitHub repository anthropics/knowledge-work-plugins). The skill gives three examples of it: duplicated logic, poor abstractions and magic numbers, meaning unexplained literal values written directly into code. The risk that the skill attaches to code debt is twofold: bugs and slow development.